The general counsel of a small game studio holds a logo registration, a patent, several web addresses and a registered character design, and she wonders whether one list can cover such different things. The register of the `/ip-legal:portfolio` skill, part of the IP Counsel plugin in Anthropic's claude-for-legal repository, gives every asset a `type`, and the template's trademark entry lists the `status` values:

```yaml
type: "trademark"       # trademark / patent / copyright / design / domain
status: "registered"    # pending / registered / lapsed / abandoned / cancelled
```

Each entry also records the jurisdiction, the mark or title, the record owner, application and registration numbers, and key dates. Four further fields help her find the right system or person: `docket_id` holds the ID in an IP management system, `outside_counsel` names the firm, `business_owner` gives an email or team, and `notes` holds remarks.